A GitLab, Bitbucket, or Azure DevOps host that redirects a remote's address can keep Claude Code's `/ship` from committing or pushing. Git reveals the redirect: `git ls-remote <remote>` prints `warning: redirecting to` followed by the new address. Pass that address to `git remote set-url <remote>` and retry `/ship`. When git prints no redirect, use the steps in Claude Code's message if there are any, or push by hand. The messages involved contain `Couldn't reach` or `didn't answer, or it has no branches yet`.